Skipping the SDK changes what a streaming client of the Claude API has to read. With raw HTTP, the response arrives as text in which a line giving an event name is followed by a line of JSON, and the `type` inside that JSON is the same string as the event name. Two consecutive events from a text reply look like this:

```
event: content_block_delta
data: {"type":"content_block_delta","index":0,"delta":{"type":"text_delta","text":"Hello"}}

event: content_block_stop
data: {"type":"content_block_stop","index":0}
```

This wire format is called Server-Sent Events, or SSE.